A trivia-game studio uses Claude to judge players' free-text answers. Its developer tells the tuning loop to stop once accuracy gains fall below half a point, although identical reruns of her eval differ by about two points. Rounds look like progress or stagnation at random.

The problem is the size of delta, the improvement threshold in the "until plateau" stopping rule of the `/claude-api hillclimb` workflow. That rule ends the loop after the target metric gains less than delta for K consecutive rounds, with K at least 3. Delta has to sit above the eval's noise floor, the score variation measured before round 1 with nothing changed. A stopping threshold finer than the eval can resolve never fires honestly, because chance swings can cross it.

With two points of measured noise in this eval, she sets delta above two points before the loop begins.